A translation startup runs one service on Claude Opus 4.8 and another on Claude Opus 5. Its finance spreadsheet has blank rate columns for both, needed to estimate a move to Claude Fable 5.2.

One set of prices fills both Opus columns. Claude Opus 4.8 and Claude Opus 5 each cost $5 USD per million input tokens and $25 USD per million output tokens. Prompt cache reads on these two models cost $0.50 USD per million tokens.

The cache read figure depends on the model, so it shouldn't be copied into the new column. Claude Fable 5.2 charges $0.20 USD per million tokens for cache reads, along with $8 USD per million input tokens and $40 USD per million output tokens. The per-token price change is identical for both services.